**Glossary: terms for agent-written workflows in self-hosted Claude Managed Agents**

**Dynamic workflows.** A beta feature for large tasks. The agent writes a script that starts many agents and combines what they return. Reviewing hundreds of documents with one agent assigned to each document is a typical use.

**Workflow run.** One execution of such a script. The operator's own server carries it out in the background. With default settings, a run can start 1,000 agents and can last about a day.

**Workflow script.** The code that the agent wrote to coordinate the run. It executes inside the server's process, and no other agent-written code does. An organization should leave dynamic workflows on only if it accepts agent-written code that runs outside a sandbox.

**Interpreter.** The layer that confines the script. It blocks files, the network, other programs, environment variables, credentials and other sessions. No sandbox surrounds the interpreter.

**Workflow agent.** An agent that the script defines. It runs as a thread of the same session, and it has the tools, credentials and permission policies of the session's agent. The credential restriction on the script therefore does not carry over to the agents that the script starts.

**Session budget.** A spending limit that a client sets on a session. Because the default bounds on a run are large, clients should set one on every session whose agent has workflows. The amount is in cents, so "500" means $5.

**`workflows.max_agents_per_run`.** The server setting for how many agents each new run can start. An operator who wants smaller runs lowers it in the settings file and applies the change.